**Q: What's the one big idea behind the scientific-problem-selection skill in Anthropic's Bio-Research plugin?**

A: It is summed up in the skill's own line, "Problem Choice >> Execution Quality," meaning that which problem you pick matters far more than how well you carry it out. The skill reasons that even brilliant execution of a mediocre problem yields incremental impact, while good execution of an important problem yields substantial impact. The skill is part of the Bio-Research plugin in Anthropic's knowledge-work-plugins GitHub repository. It is a conversational framework for choosing research problems systematically, based on Fischbach and Walsh's "Problem choice and decision trees in science and engineering" (Cell, 2024).